**`file_upload` without restrictions exposes readable files**

`file_upload` is risky when implemented with no limits. Claude writes the `paths` for this optional member of the Claude API's browser use tool while it is reading untrusted pages. A malicious page could therefore direct the upload of any file your executor (the code running the browser) is able to read, and send it to a site the page controls. The defense is a dedicated, allowlisted upload directory. It must differ from the browser's download directory; otherwise every file a page causes to be downloaded becomes uploadable.